Marisol builds software for a language school. She has been asked to write a program that runs on a Linux machine and takes part in live video lessons. She wants to read one example from start to finish before she writes anything, so that she does not have to piece the steps together from fragments.

The partner-built Zoom plugin in Anthropic's knowledge-work-plugins GitHub repository has such an example. Its Session Join Pattern guide is at `skills/video-sdk/linux/examples/session-join-pattern.md` inside the plugin. The guide describes itself as a complete, working example of joining a Zoom Video SDK session on Linux. It covers four things: generating the JWT (the signed token needed to join), configuring the session, handling events, and cleaning up. It opens with system prerequisites, shows token generators in Python and Node.js, and then gives a C++ implementation.